**Commands that both Claude and the user can run**

An author who wants a Claude Code slash command to be runnable by Claude on its own as well as by a person needs to add nothing to the command file. Out of the box, the SlashCommand tool can reach the command, which lets Claude call it programmatically, and manual use still works. This state comes from an optional frontmatter field that the plugin-dev plugin's frontmatter reference documents with a default of false: `disable-model-invocation`.